# Troubleshooting Briefing: Telling Zoom Authorization Failures Apart

The authorization-patterns reference in the partner-built `zoom-plugin` (anthropics/knowledge-work-plugins) gives patterns for your own backend in which a request can be refused at different points. The wording of the error shows where it stopped. Scopes are the permissions granted to a Zoom OAuth token, and roles come from your app's auth system.

**On a guarded Express route.** The reference stacks two middleware checks so that only admins whose token has `user:write:admin` can delete users:

```javascript
app.delete('/api/users/:id',
  requireRole(['admin']),
  requireScopes(['user:write:admin']),
  async (req, res) => {
    await deleteUser(req.params.id);
    res.json({ success: true });
  }
);
```

A 403 with `error: 'forbidden'` and "Insufficient role permissions" comes from `requireRole`. Compare `required_roles` with `your_role`, where `'none'` means that no role was found at `req.user?.role`. A 403 with `error: 'insufficient_scope'` comes from `requireScopes` and concerns the token.

**Before a chain starts.** A chain is an ordered list of operations run by `executeAuthorizedChain`. An error reading "Cannot complete operation chain. Missing scopes: ..." originates in `validateChainPermissions`, which checks the combined `requiredScopes` of all operations up front. No step has executed when it appears.

**Partway through a chain.** Each step runs inside this handler:

```javascript
} catch (error) {
  if (error.response?.status === 403) {
    throw new Error(`Authorization failed at step "${op.name}": ${error.response.data.message}`);
  }
  throw error;
}
```

An error starting `Authorization failed at step` means that the upfront check passed and a step then received an HTTP 403. The quoted name identifies that step, and the text after the colon is the API's own message. Errors of every other kind are rethrown as they were, with no step name added.